# Review comments on a team setup note for the Claude Code VS Code extension

A teammate drafted this note for new developers:

```text
1. Our MCP servers are in .vscode/mcp.json, so Claude can already use them.
2. For the server we reach by URL, pick the stdio transport.
3. Control reload behavior with CLAUDE_CODE_RESUME_ variables
   in the environmentVariables setting.
4. Delete old sessions freely; you can undo it.
```

**Line 1.** Model Context Protocol (MCP) servers give Claude access to external tools, databases, and APIs, but an entry in `.vscode/mcp.json` isn't enough. Those servers, like the ones in a VS Code profile's `mcp.json`, also have to be added in the dialog that `/mcp` opens.

**Line 2.** The transport is wrong. A URL takes HTTP; stdio is for a local command. Spell out the procedure: type `/mcp` in the prompt box, click **Add server**, enter a name, choose the transport and enter the URL or command, select a scope, and click **Add server** at the bottom. Confirm from a new conversation that `/mcp` shows **Connected**.

**Line 3.** Variables beginning with `CLAUDE_CODE_RESUME_` do nothing in the chat panel, set there or in VS Code's environment. By default, Claude resumes a step that a reload interrupted within the last hour, with exceptions such as a session open in another Claude Code process. Anyone who wants Claude to wait should uncheck `continueAfterReload`.

**Line 4.** Deleting is permanent. The **Delete...** item, reached by right-clicking in the sessions list, applies to sessions not open in a chat and requires both the **New Look** setting and Claude Code v2.1.339 or later.